**I got a 503 refreshing a Claude sign-in, retried, and now it's `invalid_grant`. Did my retry break something?**

Retrying was correct. Under signing in with Claude (a Beta Service), a 5xx, a 429, or no response at all calls for a retry with the same `refresh_token`, after waiting at least as long as any `retry-after` header says. A retry returns `invalid_grant` if the earlier request actually completed, and the remedy is to sign the person in again.

Two habits do cause damage, so check your code for them. Send only one refresh at a time, and never resend a `refresh_token` that a response has already replaced, since doing so might also end your newest tokens.